A math-coaching app works smoothly until a long session is summarized, and then the very next request fails with a 400 error. The developer's code places the summary first and copies the last few messages after it verbatim, Claude's reasoning included.

The app uses threshold compaction, a beta feature of the Claude Messages API (header `compact-2026-01-12`) that returns a summary in a `compaction` block. The copied `thinking` and `redacted_thinking` blocks are a likely cause. Claude produced them while the full history was present. On models with preserved thinking, those blocks fail the prefix check once a summary replaces that history, and a failed check can cause a 400 error.

One fix is to strip both block types from the kept assistant turn, dropping the turn if it ends up empty. Alternatively, setting `prefix_mismatch_behavior` to `"drop_block"` with the `thinking-binding-controls-2026-08-01` beta header has the API drop them, subject to model conditions.